**FedRAMP is mandatory for us. Which Claude options qualify?**

Three do. According to Anthropic, customers requiring FedRAMP compliance must either use Claude for Government or access Claude models through a FedRAMP-authorized cloud service provider (CSP). The two CSP routes are Amazon Bedrock in AWS GovCloud and Google Cloud Vertex AI with Assured Workloads. All three options are FedRAMP High. Claude for Government is Anthropic's application for government users, while Bedrock and Vertex AI are how you use the Claude API inside a FedRAMP environment. Claude Enterprise and the Claude API bought from Anthropic, including Claude Platform on AWS, are not FedRAMP authorized today, so they do not meet the requirement.